**Finding the tipping point for a bike-shop advisor**

Shoppers sometimes walk away to measure a frame before replying to a parts advisor on Claude Sonnet 5.5. The developer wants to know what share of late replies makes longer storage of the conversation worthwhile.

For Claude prompt caching, the break-even between the 5-minute default and the 1-hour duration is about 1 paused turn in 30 on Claude Sonnet 5.5 and Claude Opus 5.5. The working rule, 1 in 20, leaves a margin. In Anthropic's test on Sonnet 5.5, the two settings cost about the same at 1 turn in 20, and the 5-minute setting cost 54% more at 1 turn in 10.

Prices put other models in the same range: every current model uses the same cache-write multipliers, and a cache read costs at most a tenth of the input price. On Sonnet 5.5, keeping the 5-minute cache warm can cost less still.